**Manual mode and tool confirmation in chat**

Manual mode, in chat, makes Claude ask the person for confirmation before it uses a tool, such as one supplied by an MCP server. The person does not have to approve every tool each time. They can choose to always allow a tool that only reads data while continuing to confirm others. On a room booking MCP server, for instance, someone can always allow `find_available_rooms`, which only looks up free rooms, and keep confirming every call to `book_room`, which adds a booking.